An error, an empty series or a metric returned under a name other than the one asked for all signal a series the backend does not hold. In that case the merchant agent in Anthropic's anthropics/commerce-agents repository should call the series unavailable and tell the operator which question stays unanswered. If the agent instead calculates something from data it did receive, for example a sell-out date at the current pace, a run rate or a shortfall, the inputs appear next to the result. Both instructions come from the `performance-insights` skill.